Client-side compaction shortens the message list sent to the Claude API, so a thinking block that sat at one index turns up at another on the next request. Truncation has the same effect. On models with preserved thinking, such as Claude Fable 5.2, a tally of dropped blocks that treats each `path` from `input_transformations` as unique then counts one block twice. The remedy is to identify the block by its `signature` (`data` for `redacted_thinking`) and store the path only as detail, which is how the replay script `drop_block_probe.py` works.